**Did Claude see the screen after it acted?**

Samira, a test lead, notices that Claude occasionally seems lost after a tap in Claude Desktop's iOS Simulator. She wonders whether it received any description of the new screen.

Claude Code's OpenTelemetry event `claude_code.host.mobile_simulator.action` (Claude Code v2.1.213 or later) helps her check. On some calls that ask to read the screen after the action, it includes `sdk_host.screen_read`. The attribute shows whether the read gave Claude the accessibility tree, which lists the elements and text on the screen.

- Claude got the tree: `"agreed"`, `"changing"`, `"spinner"` or `"unchanged"`
- Claude didn't get the tree: `"failed"`, `"stopped"` or `"two_screens"`

Samira filters for the second group to find the actions after which Claude had no tree. She can't inspect the screen contents this way, because the tree itself isn't in the event.